Forty support reps and three platform engineers at a parcel-locker company need roles on its agent server. Each session carries a region value that the server passes to a dispatch service, and dispatch acts on that value.

On a self-hosted Claude Managed Agents server with single sign-on, `developer` and `user` have the same access to agents, skills, sessions, vaults, memory stores, and environments. They differ when the server forwards session metadata to other services in request headers or agent tokens. A `developer` can set the forwarded keys to any value. A `user` who sets one gets a `403` error.

Since dispatch relies on the region, only people trusted to choose it should get `developer`, and everyone else gets `user`. In the issuer entry's `roles` list:

```yaml
roles:
  - group: platform-engineers
    role: developer
  - group: support-reps
    role: user
```